**The `agents` parameter when resuming (Claude Agent SDK)**

`agents` is the `query()` option that defines custom subagents in code. When you resume a custom subagent, the parameter is needed twice: the first query and the resuming query must both receive the same agent definition. In Python, storing the definition in one constant lets both calls share it.

```python
AGENTS = {
    "endpoint-finder": AgentDefinition(
        description="Locates and catalogs API endpoints in a codebase.",
        prompt="You find and document API endpoints. Report each endpoint's path, method, and handler.",
        tools=["Read", "Grep", "Glob"],
    )
}

first = ClaudeAgentOptions(allowed_tools=["Read", "Grep", "Glob", "Agent"], agents=AGENTS)
second = ClaudeAgentOptions(
    allowed_tools=["Read", "Grep", "Glob", "Agent"], agents=AGENTS, resume=session_id
)
```